`Anthropic`, `Anthropic.Models.Messages` and `Anthropic.Models.Messages.Batches` are the three SDK namespaces that C# code imports when it works with the Claude Message Batches API through the Anthropic C# SDK. After those `using` directives, the client is built with a target-typed `new()` and no arguments, and batch calls go through `client.Messages.Batches`.

```csharp
using Anthropic;
using Anthropic.Models.Messages;
using Anthropic.Models.Messages.Batches;

AnthropicClient client = new();
```